`append_messages()` raises if you call it on an Anthropic Python SDK tool runner while handling a compaction response, the message with `stop_reason == "compaction"` produced under the `compact-2026-09-04` beta. Replacing `messages` through `set_messages_params()` raises at that point too. The reason is that the compaction response is about to replace the runner's messages. The restriction covers the messages only, so other params can still be changed while that response is being handled.